Getting data into and out of a session in Claude Managed Agents is the job of its files support. On the way in, that means file upload, mount paths and session resources; on the way out, it means listing and downloading session outputs. What the agent can call is a separate matter handled by tools: a developer can rely on the built-in toolset or write custom tool definitions.